**Q: Roles and what they're allowed to do: where are those in Anthropic's Compliance API?**

Compliance roles live under an organization's path, and three GET endpoints expose them:

```
GET /v1/compliance/organizations/{org_uuid}/roles
GET /v1/compliance/organizations/{org_uuid}/roles/{role_id}
GET /v1/compliance/organizations/{org_uuid}/roles/{role_id}/permissions
```

The first lists the compliance roles for the organization named by `{org_uuid}`. The second gets a single role, identified by `{role_id}`. Adding `/permissions` to that role's path gives the third endpoint, which lists the role's permissions. All three need the organization identifier, and the last two need the role identifier as well.